A platform administrator at a university lab is puzzled. A new job appeared for the lab's self-hosted Claude sandboxes, yet nobody opened a new session that morning. A researcher had only replied to a conversation that had been idle for a long time.

This is expected in Claude API self-hosted environments (beta). A work item, represented by a `BetaSelfHostedWork` object, is a unit of work in such an environment, and it is queued in two situations: when a session is created, and when a long-dormant session receives new messages. The researcher's reply triggered the second case. From there, the environment worker polls for work items and picks them up to execute in a self-hosted sandbox. The SDKs and CLI include a pre-built worker that calls the work endpoints automatically.